# Code review: a usage export with two gaps

The Python script under review exports Claude API usage from `usage_report/messages`, the Messages Usage endpoint of Anthropic's Admin API. `params` holds the date range, and the key is an Admin API key (`sk-ant-admin...`).

```python
URL = "https://api.anthropic.com/v1/organizations/usage_report/messages"
headers = {"anthropic-version": "2023-06-01",
           "x-api-key": os.getenv("ANTHROPIC_ADMIN_API_KEY")}

response = requests.get(URL, headers=headers, params=params, timeout=30).json()
for bucket in response["data"]:
    for result in bucket["results"]:
        rows.append({
            "date": bucket["starting_at"][:10],
            "cache_creation_tokens":
                result.get("cache_creation", {}).get("ephemeral_5m_input_tokens", 0),
        })
```

**Comment 1: only the first page is read.** This endpoint paginates. After each call, check `has_more`; if more data exists, repeat the request with identical parameters plus `page` set to the returned `next_page`. Wrap the request in a loop with a page cap and finish each pass like this:

```python
if not response.get("has_more", False):
    break
next_page = response.get("next_page")
if not next_page:
    break
```

The next pass then sets `current_params = params.copy()` and `current_params["page"] = next_page`.

**Comment 2: cache creation drops one field.** The `cache_creation` object splits its tokens between `ephemeral_5m_input_tokens` and `ephemeral_1h_input_tokens`. The column must add both, or it undercounts whenever the 1h field is above zero.

**Suggestion.** The Claude Cookbook's `export_usage_to_csv` handles both points. It requests `bucket_width: "1d"` grouped by model, service tier and workspace, looks back 30 days by default, follows up to 20 pages, and emits a row for each result. Besides the date and the three grouping fields, its rows record uncached input, output, cache creation and cache read tokens, and web search requests.